Using the Cyber Verification Program together with Zero Data Retention (ZDR) for Claude depends on which kind of ZDR the organization has. With Enterprise Frontier Safeguards (EFS), a beta offering, the program can be used on some platforms, though not on every one. With Legacy ZDR, the organization needs a data retention exemption, and the exemption has to cover the Cyber Verification Program.